A chief marketing officer has ten minutes before a team meeting and needs the short version of a brand search: how much turned up, what it says, and what her people must decide.

The discover-brand skill in the Brand Voice plugin specifies that summary. When the discover-brand agent, which performs the search across connected platforms, returns, the skill tells Claude to present the discovery report with a summary covering four items: total sources found and analyzed, key brand elements discovered, any conflicts between sources, and open questions requiring team input. A conflict could be a 2023 style guide that disagrees with a 2024 brand update. For her meeting, the open questions are the part that names what needs the team's input.